A cloud engineer gave her team's Linux server an instance role with Amazon Bedrock access. She expected that role alone to cover the SSH sessions that developers open from Claude Desktop, so she created no AWS files for them.

An instance role on the host isn't enough by itself. In a Claude Desktop SSH remote session on Amazon Bedrock, the Claude Code engine signs in only through the named profile, so that profile must name its own source of credentials.

On the host, for each user who connects, she creates a profile with the name set in `inferenceBedrockProfile`. It goes in a `config` file, a `credentials` file, or both, located in `~/.aws` or in the folder that `inferenceBedrockAwsDir` names. This works with Claude Desktop 7.37095.0 or later and a Linux or macOS host.